# Questions and answers: events during a Claude agent's tool loop

An agent on the Claude API alternates between Claude's tool calls (`tool_use` blocks) and the application's results (`tool_result` blocks). These answers apply to models with preserved thinking, such as Claude Opus 5.6 and Claude Sonnet 5.6, where edits to `tools` or earlier messages can invalidate existing thinking.

**A plugin connected halfway through. How does Claude get its tools?**
Append a system message, meaning a message with `role: "system"` on a model that accepts them, containing a `tool_addition` block. Include the beta header that fits your case. MCP servers follow the same route, and the `tools` field isn't edited.

**How is a tool withdrawn?**
Use the same mechanism with a `tool_removal` block and the applicable beta header.

**Can one request run without any tools?**
Yes. Set `tool_choice: {"type": "none"}` on that request and send `tools` exactly as before.

**A `CLAUDE.md` that others can edit, and that the user wouldn't expect Claude to trust, just changed. How does Claude see the new text?**
One way is to tell Claude to read the file using a tool, omitting the contents from your message. The other is to author the call yourself. Once the next user message is in place, add an `assistant` message holding a `tool_use` block, then a `user` message with the file's text in its `tool_result` block. Both methods also serve for the file's initial load.

**Why might Claude Opus 5.6 ignore a handoff note placed after tool results?**
On Claude Opus 5.6, a decision or handoff note in that position might be ignored unless it begins with a line that introduces it. Add such a line at the top of the note.